**Q: We're moving our Claude Managed Agents setup from an old MCP tunnel to a new one. Can I archive the old tunnel in the morning and switch the agents over that afternoon? I'm counting on it lingering a few hours.**

It won't linger. An MCP tunnel on Claude Platform, the research preview feature that routes traffic to MCP servers inside your private network, stops accepting connections the instant it is archived. No delay or wind-down window follows, so new connections through the old tunnel would be refused from the morning onward.

Reverse the order. Get the new tunnel's stack running, point your agents at the new tunnel's URL, and test with a tool call. Archive the old tunnel last. Archiving is also permanent, so you couldn't restore the old tunnel if the migration went wrong.